**Q: We have a few long sessions still going against an old agent in Claude Managed Agents. If I archive that agent now, do those sessions get killed?**

They keep going. Calling `POST /v1/agents/{id}/archive` turns the agent (the stored configuration of model, system prompt and tools) read-only, and sessions that already exist continue to run.

What changes is session creation. Once the agent is archived, no new session can reference it. So the thing to check before archiving is any code that still starts sessions with that agent's ID, such as a scheduled job or a backend handler. Move those callers to another agent first, since the archive step is permanent and you can't bring the agent back to unblock them.